**Our request builder assembles blocks from several PHP classes, and none of them knows which block ends up last. Is there a way to get Claude prompt caching without tracking that?**

Yes. The Anthropic PHP SDK's `$client->messages->create(...)` takes a top-level `cacheControl:` argument, passed alongside `model:`, `maxTokens:` and `messages:`. With it, the cache marker is placed automatically on the last cacheable block of the request, so your classes don't have to work out the position.

Manual placement remains available when you want to choose the block yourself: add `'cacheControl' => ['type' => 'ephemeral']` to it, for example on the final text block of the `system:` array. With either method, confirm the result through `$message->usage->cacheCreationInputTokens` and `$message->usage->cacheReadInputTokens`.